**Q: We've signed a pile of agreements through PandaDoc and nobody has a clean list of what's in them. Can the Claude plugin pull one together?**

The PandaDoc plugin in the Claude marketplace includes a skill for this job, `pandadoc-contract-register`. As its listing describes it, the skill builds a register of signed contracts along with their key terms: the counterparty, the dates, the value and any negotiated provisions. Those values come from PandaDoc's extracted metadata. Each one is labelled with how confident it is, so you can see which entries in the register are firmer than others. The register concerns contracts that are already signed.